Shipping a feature across a multi-service codebase with tests, building a web application and migrating legacy code are software tasks, and Anthropic's deployment guide assigns them to a full development environment. That environment offers git integration, visual diffs, plan and code modes, direct access to the codebase, and a choice of local or remote environments. It is Claude Code, and the guide states that Claude Cowork makes no attempt to take its place.